A product manager at a utility company is drafting a roadmap with two projects. One lets field supervisors ask about maintenance schedules in claude.ai. The other is a custom dispatch app built on the Messages API. Both depend on a Model Context Protocol (MCP) server that lives on the private network, and she needs to record the release status of whatever connects Claude to it.

The connecting feature is MCP tunnels, which give Claude a path to a private MCP server, and its status differs by product. MCP tunnels are available in Claude Enterprise. On Claude Platform, they are in research preview.

Her roadmap should therefore mark the supervisors' project as using the Claude Enterprise version, with access arranged through the Anthropic account team. The dispatch app depends on the Claude Platform research preview, and the team must request access to it.